**The New Look setting (`claudeCode.newLook`)**

**New Look**, whose full name in VS Code's settings is `claudeCode.newLook`, is a setting of the Claude Code VS Code extension. It changes the design of two parts of the extension: the chat panel and the sessions list. The setting is on by default when two conditions hold together. The extension was first installed at version 2.1.339 or later, and that installation was in an up-to-date VS Code desktop app.